Preparing for and analysing one interview used to take 2 hours; with Claude it took 25 minutes. Topic coverage grew as well, with 30% more topics included compared to previous reports. Anthropic reports both numbers in its case study of Audience Strategies, the Claude Enterprise customer that produces the "State of Electronic Music" report in partnership with the Night Time Industries Association.